A construction estimating product generates an enormous JSON schema covering every trade, material and room type. The request has only a few tools, yet it waits about three minutes and then fails. The developer considers making his HTTP client wait longer.

A longer wait on his side doesn't change the limit he may be hitting. With structured outputs, the feature that makes Claude follow a JSON schema, the Claude API compiles the schemas and enforces a compilation timeout of 180 seconds as a final limit. A schema can pass the explicit check, 256 tools with `strict: true` per request, and still reach the timeout when its compiled result is very large. Some limits differ on Claude 5.5 and earlier models.

The fix matches the one for the 400 error `Schema is too complex for compilation.`: reduce the schema's complexity.